**Q: How far back can I pull cost data? I was hoping to start from mid-2025.**

Mid-2025 is out of range. On the Claude API's beta Get Cost By Dimension endpoint, `GET /v1/organizations/analytics/cost`, the required `starting_at` query parameter must be no earlier than 2026-01-01T00:00:00Z. A rolling limit applies too: on the first page of results, `starting_at` must fall on a UTC day no more than 456 days before the current UTC day.

The value marks the start of the range, it is inclusive, and it must be a timezone-aware RFC 3339 timestamp:

```
GET /v1/organizations/analytics/cost?starting_at=2026-03-01T00:00:00Z
```